**Can a user change the Claude for Government sign-in settings in Claude Code?**

A user who writes a different value for a key such as `forceLoginMethod` into their personal Claude Code settings does not override what the agency deployed for Claude for Government, where Claude Code is in early access. That enforcement depends on delivery: the configuration must come from a machine-level Windows policy, a macOS configuration profile, or a system file. Configuration delivered in one of these ways is Claude Code's managed settings.